Tool inputs and tool results in Compliance API session transcripts (Claude Enterprise) are size-limited in the same way for local and remote sessions. Each tool input, and each text entry within a tool result, is truncated to 10,000 bytes by default, with up to about 1 MiB available on request. File contents reach the transcript through these tool calls, as text only. Non-text content appears as a placeholder in local sessions and is omitted from remote ones.